Developers who prefer an API key over AWS IAM (SigV4) can use one on each of the three AWS routes to Claude, but the type of key varies by product. For the Amazon Bedrock offerings `bedrock-mantle` and `bedrock-runtime`, the key is an Amazon Bedrock API key. For Claude Platform on AWS, which also accepts IAM with SigV4, the matching credential is a Claude Platform on AWS API key.